**Can one group in Claude Desktop 3P use a different inference provider setup? And will it still pick up my org-wide edits?**

A permission policy, the Enterprise Admin Console's per-group set of overrides, can give a group its own connection. In the policy, click **Edit** next to **Inference provider**. The fields begin as a copy of the organization-wide connection, except that request header values are left out. Change what should differ and enter the header values again.

Most org-wide edits stop applying. The group uses only that policy's connection and model settings, so later changes on the **Connection** page don't reach it. The exception is **Disabled models**: changes to that organization-wide list still apply to the group.